A recruiting assistant schedules interviews through slow calendar lookups. The developer chose to leave one of Claude's responses out of the conversation, and the async tools procedure for that case calls for changing the `user` message sent last. A search for a way to update the stored message finds nothing.

Message threads, the beta Messages API feature behind the `thread` field (header `message-threads-2026-08-12`), are append-only. A later request can't change an earlier message, and no API lists, reads or deletes a thread.

Make the change locally instead. Edit that `user` message in your own copy of the conversation, then replay everything in a new thread with `"thread": {"type": "create"}` and the full `messages`, `system` and `tools`. Continue from the new response's `id`.